Leila opened her editor to write a scoring function for a code generation prompt that runs on Claude with Amazon Bedrock, and stalled on the first line. She realized that she had never decided what a good answer looks like.

Clear evaluation criteria have to exist before any grader is implemented. A grader is the code, model or person that scores outputs in a prompt evaluation, and the criteria settle how Leila will know that her prompt produces good outputs. For a code generation prompt, Claude Academy's Claude with Amazon Bedrock course suggests three example criteria:

- **Format:** the response returns only Python, JSON or regex, without explanation.
- **Valid Syntax:** the produced code has valid syntax.
- **Task Following:** the response directly addresses the user's task with accurate code.

Leila writes these down first and builds her graders afterward.